Suppose a script uploaded several reports to the Claude Files API and never saved their IDs. Printing an inventory recovers them. With Anthropic's TypeScript SDK (0.119.0 or later, no beta header), an asynchronous loop visits the stored files one at a time and logs the ID next to the filename and byte count:

```typescript
for await (const f of client.files.list()) {
  console.log(`${f.id}: ${f.filename} (${f.size_bytes} bytes)`);
}
```

Here `client` is an `Anthropic` instance. The method being iterated is `client.files.list()`, and running it is free. Amazon Bedrock and Google Vertex AI have no Files API.